**The Username mapping as a cause of OneLogin mismatches with Claude**

Username is a OneLogin profile field that is separate from Email and can hold a different value, such as an employee ID or a short name. A common misconfiguration of the Claude app maps the email attribute to Username on the Parameters tab, which controls SCIM provisioning, while the SAML attribute statement used for single sign-on sends the Email field. Claude needs an exact string match, so the login doesn't connect to the seat. Enterprise plans and Console organizations using SCIM provisioning are the ones affected.